An accounts payable analyst at a construction firm finds one difference that has been open for 70 days and another that dates back four months. He has been handling both himself and is unsure when someone more senior should hear about them. Under the aging analysis in the reconciliation skill of Anthropic's finance plugin, both have passed the point of working alone. The 70-day item is "Overdue" (61-90 days), so he escalates it by notifying his supervisor and documenting the investigation. The four-month item is "Stale" (90+ days) and goes to management, since a write-off or adjustment may be needed. The skill assists with reconciliation workflows but is not financial advice; qualified financial professionals should review the reconciliation before it is signed off.